The seat fee on the usage-based Claude Enterprise plan pays for access to the platform and nothing more. It includes no usage. Each token that the team uses in Chat, Claude Code, or Cowork is billed separately at standard API rates, on top of the seat cost and according to what was actually consumed. This pricing model differs from the way Team plans are priced.